**Pairing session: a token provider and an unexpected `sub`**

Mara's Python service uses a token provider, a function that fetches a JWT-SVID (a short-lived identity token) from the Idira Secure Workload Access (SWA) Agent. The Anthropic SDK exchanges it for a Claude API access token through Workload Identity Federation.

**Mara:** The exchange fails with `match_subject_prefix`. Our SPIFFE IDs come from a custom template, and I wrote the rule with the ID I expected.

**Jun:** That's the right first step. The second is confirming the ID from the token's claims.

**Mara:** I tried in a debug container and got no token.

**Jun:** SWA issues nothing to a debug container or host shell that the node group's policy doesn't match. Use the application container, set `SPIFFE_ENDPOINT_SOCKET`, and run this with py-spiffe:

```python
import base64, json
from spiffe import JwtSource

with JwtSource() as source:
    svid = source.fetch_svid(audience={"https://api.anthropic.com"})
payload = svid.token.split(".")[1]
claims = json.loads(base64.urlsafe_b64decode(payload + "=" * (-len(payload) % 4)))
print(claims["iss"], claims["sub"], claims["aud"], claims["exp"] - claims["iat"])
```

**Mara:** What should I see?

**Jun:** The issuer URL you registered in `iss`, the ID your rule matches in `sub`, and `https://api.anthropic.com` within `aud`. The last number should be at most `3600`, unless the issuer's maximum was raised. A wrong `aud` would mean requesting the token with the Anthropic audience.

**Mara:** Only `sub` is off. It's my service's ID, just not the one in the rule.

**Jun:** Then change `subject_prefix` to match. That fix applies when `sub` belongs to your workload or its spiffe-helper.